**`ConfigChange` hook (Claude Code)**

`ConfigChange` is the Claude Code hook event for tracking when settings or skills files change during a session. A hook is a user-defined shell command that Claude Code runs when its event fires. The matcher of a `ConfigChange` hook filters by configuration type and accepts these values:

- `user_settings`
- `project_settings`
- `local_settings`
- `policy_settings`
- `skills`

Coverage is not complete, because some changes skip the hook.